**Q: I've built plenty of rules engines. Surely extraction rules plus NLP would be enough to fill clinical registries from patient records?**

Not according to Anthropic's April 8, 2026 article on Carta Healthcare. It says rules-based systems and natural language processing (NLP) can handle predictable documentation, but clinical language is rarely predictable. The same finding may be recorded in a structured field at one hospital and as free text in a clinical note at another, so extraction logic mapped to one documentation pattern does not carry over. Edge cases multiply and context matters. The article also names the cost of errors in clinical data abstraction, the work of turning records into registry-ready data: flawed quality data that undermines the registry entirely.